On his Kubernetes cluster, Anton runs a scheduled job that fetches a new bearer token, remounts it and restarts the Claude apps gateway. He would like to retire the job and stop storing a static credential.

Workload Identity Federation on a `provider: anthropic` upstream replaces a static key or bearer. Setup takes two steps. First, Anton creates a federation rule. Second, he mounts his workload's OIDC JWT as a file; a Kubernetes projected service-account token fits his cluster, and a CI platform's id-token is another example. The gateway exchanges that JWT for a short-lived bearer and refreshes it automatically.

```yaml
upstreams:
  - provider: anthropic
    auth:
      federation_rule_id: ${ANTHROPIC_FEDERATION_RULE_ID}
      organization_id: ${ANTHROPIC_ORGANIZATION_ID}
      identity_token_file: /var/run/secrets/anthropic/id-token
```

A new token in `identity_token_file` takes effect without a restart. If his rule covers more than one workspace, he must add `workspace_id` as well.